Callme is one of the components included in /call Me, a Claude marketplace plugin that lets Claude call or text the user's iPhone or Android phone. The plugin's listing labels Callme with the note "Runs on your computer", meaning the component runs on the user's own machine. It is listed separately from call-me, a similarly named item in the same plugin.